A sector specialist, Hannah, backed a stock for three reasons. Months later she senses that one reason is failing while another holds, and she wants to see them side by side.

The thesis-tracker skill, in the equity-research plugin of Anthropic's anthropics/financial-services repository, has Claude maintain a running thesis scorecard. The table has one row per pillar, a pillar being a supporting argument for the investment thesis. Its columns are Pillar, Original Expectation, Current Status and Trend. The skill's sample looks like this:

```
| Pillar | Original Expectation | Current Status | Trend |
|---|---|---|---|
| Revenue growth >20% | On track | Q3 was 22% | Stable |
| Margin expansion | Behind | Margins flat YoY | Concerning |
| New product launch | Pending | Delayed to Q2 | Watch |
```

The sample trend labels are Stable, Concerning and Watch. With each of her three reasons in its own row, Hannah can see which one is slipping.